Recurring work, such as a research summary that is needed again and again, can be set up once and left to Claude. The user saves the task, picks how often it should repeat, and can also trigger it manually whenever it is wanted. A laptop or phone doesn't need to be connected at run time, because execution happens in the cloud. In Claude Cowork, Anthropic's agentic product for paid plans, this feature is called scheduled tasks.